How a proposed allocation would have performed in a period that is already over is not a statement about its future behavior. Claude for Financial Advisors applies that distinction when it compares a household's current holdings with a proposed set: the result describes the past and makes no claim about what the allocation will do. The framing is written into the "Performance comparison" line of the drift-analysis template used by the plugin's portfolio-rebalance-review skill.